**Since the SDKs discriminate toolset config entries by `type`, I assume my hand-written JSON for Managed Agents is invalid without it?**

It's still valid. The SDK's union typing doesn't alter the JSON that an entry serializes to. In Claude Managed Agents (beta), `type` is optional when you construct a `configs` entry, because the server infers it from `name`. A request whose entries set only `name`, `enabled` and `permission_policy` is accepted whether or not `type` is present. This toolset omits it on the entry:

```json
{
  "type": "agent_toolset_20260401",
  "configs": [
    { "name": "web_search", "enabled": false }
  ]
}
```

Responses always include `type` on each entry, so expect the field when you read the configuration back. If you do send it, use the same value as `name`. In C# and Go the fields are `Type` and `Name`.